**Q: Go SDK user here. I set thinking to `disabled` and the Claude API came back with a 400. What should the request contain instead?**

If the model has thinking always on, the request should contain no thinking setting at all. Those models refuse `thinking: {"type": "disabled"}` with this `invalid_request_error`:

```text
"thinking.type.disabled" is not supported for this model. Use "thinking.type.adaptive" and to minimize thinking, set "output_config.effort" to "low".
```

Leave out the field, which is named `Thinking` in the Go and C# SDKs and `thinking` elsewhere. With the field omitted, the model uses adaptive thinking and the error goes away. Thinking itself stays on. To cut the cost or latency it adds, lower the effort level through `output_config.effort`.